**`path_to_claude_code_executable` and `path_to_bun_executable`**

`path_to_claude_code_executable` is an optional input of the Claude Code Base Action (`anthropics/claude-code-base-action@beta`) that gives the path to a custom Claude Code executable. One lookup rule applies to it: when the value is a name without a slash, it is looked up on `PATH` only. A sibling input, `path_to_bun_executable`, gives the path to a custom Bun executable. Both inputs default to the empty string `''`.